A tunnel domain that doesn't match the real tunnel is something you can spot in the proxy's log of a Claude Enterprise MCP tunnel. Read the `tunnel_domain` field in the error line and set it beside what the tunnel's page in claude.ai displays. A mismatch is resolved with the steps for correcting a wrong tunnel domain or ID. Make this comparison whenever the proxy logs `refused inner TLS handshake`.